With `maxTokens: 4096` on a pre-4.6 Claude model, a thinking budget of 2048 is valid, 4096 is too large and 512 is too small. The rule behind those numbers is that the budget must be at least 1024 and must stay under `maxTokens`. Models older than Claude 4.6 receive this budget in the Anthropic PHP SDK as `budgetTokens`, inside a `thinking:` array of type `enabled`.

```php
$message = $client->messages->create(
    model: $model, // older than Claude 4.6
    maxTokens: 4096,
    thinking: ['type' => 'enabled', 'budgetTokens' => 2048],
    messages: [['role' => 'user', 'content' => 'Factor 1001 into primes.']],
);
```